The 30-day data retention requirement of Claude Opus 5.6 extends beyond the Claude API to cloud platforms, where retention might need to be turned on first. Claude Models on Google Cloud (Google managed) enforces it through data sharing: until that is turned on, requests for Claude Opus 5.6 return a 403 error. Projects that have been approved to use the model with zero data retention (ZDR) are exempt from this step.